**Questions and answers: ad numbers that look good and mislead**

These answers reflect the diagnostics reference of the ad-manager skill in Anthropic's Small Business plugin.

**Impressions are up. Is that good news?**
Impressions only count how many times an ad showed, and the metric rewards cheap, worthless audiences. Claude is told never to lead with it.

**What about spend and cost per click?**
Spend records what the campaign cost and reveals nothing by itself. Cost per click gives the cost of attention without saying anything about quality.

**Which number should come first, then?**
The instruction is to lead with cost per result when tracking exists, and with cost per closed job when the CRM (customer relationship management system) can supply it.

**Click-through rate is high, but few people convert. Should the ad be rewritten?**
No. CTR shows whether the creative earns attention, and a strong CTR with weak conversion means the ad is working while the landing page or the offer is failing. A great CTR to a bad landing page still produces nothing, so the ad should be left alone.

**When is the ad itself the thing to change?**
New creative is the remedy when CTR falls while frequency, the number of times the average person saw the ad, climbs. That pattern is creative fatigue, and more money does not fix it.

**The dashboard looks healthy, yet the phone is quiet. Which is right?**
The reference says to trust the phone and check three things: a broken lead form, leads going to a mailbox nobody reads, and tracking that double-counts.